A design student has cloned a carrier shopping demo to study its layout. He has no credentials set up and wonders how much of it he can look at. In the telecom example (ACME Mobile) of Anthropic's anthropics/commerce-agents repository, the answer depends on whether he wants to chat with the agents.

Browsing the catalog needs no key, and neither does using the merchant portal's widgets, so he can explore those right away. Chat is different: it needs `ANTHROPIC_API_KEY`. The key can go in either of two places, the `.env` file at the root of the repository or the environment. Once it is set in one of them, he can try storefront prompts such as "Add a Roaming Day Pass to my cart for my trip next week."